# Choosing a credential for the Anthropic Terraform provider on the Claude API

Start from the resources that a provider block will manage. On the Claude API they fall into three groups, and each group accepts different credentials.

**Are they Claude Managed Agents resources, such as agents, vaults or skills?** Three choices work: a federation profile whose rule has `workspace:developer`, a login with the default scopes, or a workspace-scoped Developer API key. No other federation scope works, and an Admin API key is not accepted. Signing in with `--scope org:admin` replaces the default scopes, so that login does not fit this group.

**Are they workspaces, workspace members, external keys, OpenTelemetry destinations or the organization user data sources?** Use a federation rule with `org:admin`, a login with `--scope org:admin`, or an Admin API key. A workspace-scoped Developer API key is not accepted. The Admin API key has a limit here: for changes to workspace members, external keys or OpenTelemetry destinations, use an `org:admin` token.

**Are they service accounts, workspace service accounts, federation issuers, federation rules or federation rule workspaces?** These endpoints need an `org:admin` token, from a federation rule with that scope or from a `--scope org:admin` login. Both the Admin API key and the workspace-scoped Developer API key are ruled out.

**What if all you hold is a token?** Classify it by origin. One obtained through the federation environment variables is treated as a federation profile. One placed in `ANTHROPIC_AUTH_TOKEN`, or in the block's `auth_token` argument, is treated as the credential it was issued from.

**Does `org:admin` cover every organization change?** It does not. Certain changes must be made in the Claude Console even with that scope. Managing a federation rule that itself grants `org:admin` is one of them.